**How to scope an app that manages dispositions, engagements and notes in Zoom Contact Center**

These steps use the Zoom plugin's classic OAuth scopes reference, `skills/oauth/references/classic-scopes.md` in the `partner-built/zoom-plugin` folder of `anthropics/knowledge-work-plugins`, which draws on developers.zoom.us/docs/integrations/oauth-scopes/. A scope is a named permission tied to a list of Zoom APIs.

1. **Define dispositions.** Request `contact_center_disposition:write:admin`, described as "Manage your contact center disposition information". Its six APIs create, update and delete a disposition and create, update and delete a disposition set.
2. **Attach them to queues.** Assigning and unassigning queue dispositions and disposition sets is listed under a different scope, `contact_center_queue:write:admin`. That scope is broad. It also creates, updates and deletes queues (with batch create from a template and batch delete), assigns and unassigns agents, supervisors and teams, updates a queue's operating hours and interrupt settings, assigns and removes inbox access queues, schedules a callback on a queue, and creates business hours and closure sets.
3. **Act on engagements.** Starting an engagement, updating one and controlling its recording come under `contact_center_engagement:write:admin`.
4. **Check on engagements.** To poll an engagement recording's status or get an engagement's survey, add `contact_center_engagement:read:admin`.
5. **Read notes.** `contact_center_note:read:admin` lists notes, gets a note and lists engagement notes.
6. **Edit notes.** Enter the name exactly as `contact_center_note:write`. It has no `:admin` suffix, and its one associated API updates a note.

The resulting list is:

```
contact_center_disposition:write:admin
contact_center_queue:write:admin
contact_center_engagement:write:admin
contact_center_engagement:read:admin
contact_center_note:read:admin
contact_center_note:write
```